To let someone chat with an agent about a spreadsheet, an app needs an interface and a place where analysis code can run. One example splits this cleanly in two. A single Claude Managed Agents session per conversation keeps the transcript, executes `bash` and pandas inside a sandbox, and reports each step as an event, while assistant-ui draws everything visible: composer, thread, sidebar and tool cards. Anthropic publishes this spreadsheet analyst as `managed-agents/assistant-ui` in the claude-quickstarts repository.